**Q: Reviewing Launch Radar's security design. My read is that exactly one component ever handles raw ticket content. True?**

True. In Launch Radar, the launch-tracker template from anthropics/claude-for-legal, `tracker-reader` is the only one of the three isolation tiers that touches untrusted tracker content. Its tools are limited to `Read` and `Grep`, and its connectors to Linear, Jira (atlassian) and Asana are read-only. What it returns to the rest of the pipeline is a length-capped, schema-validated JSON list of launches. The other components, namely `risk-classifier`, the orchestrator and `memo-writer`, are all listed as not touching untrusted tracker content.